The author of a Python command-line bookkeeping assistant shows Claude's output live while it totals expenses with a tool. To save each turn to a history file, he has been gluing text fragments together by hand.

That workaround is unnecessary with the beta tool runner in the Claude Python SDK, the helper that runs tools and manages the agentic loop. When the runner is created through `client.beta.messages.tool_runner(...)` with `stream=True`, each item it yields is a stream, and that stream's `get_final_message()` method returns the accumulated message for the turn.

```python
for message_stream in runner:
    for event in message_stream:
        print("event:", event)
    print("message:", message_stream.get_final_message())

print(runner.until_done())
```

The outer `for` advances turn by turn and the inner `for` delivers events. He can write the result of `get_final_message()` to his history file. Anthropic's example closes with `print(runner.until_done())` after the loop.